A furniture retailer's developer wants shoppers to choose among several hundred sofas, with thumbnails and a search box, right inside the chat. The plain form her server can already show offers only basic fields.

That plain form is MCP (Model Context Protocol) elicitation, which handles confirm dialogs, enum pickers and short flat forms. The elicitation reference of the `build-mcp-server` skill in Anthropic's `mcp-server-dev` plugin says to escalate to widgets, the interactive UI that the `build-mcp-app` skill adds inline in chat, when data doesn't fit elicitation's schema constraints or rich UI is needed. Its cases are nested or complex data structures, scrollable or searchable lists (100+ items), visual preview before choosing (image thumbnails, file tree), live-updating progress or streaming content, and custom layouts, charts or maps. Her catalogue matches two of them: a long searchable list and a visual preview.